For a user who wants an overview of their current workload, the expected response is a summary of the Active and Waiting On lists in `TASKS.md`, with overdue or urgent items called out. Claude is instructed to read the file first and produce that overview when it hears phrases such as "my tasks" or "what's on my plate". The instruction comes from the task-management skill in Anthropic's productivity plugin.